`parse()` turns a raw response in the Anthropic Java SDK into an instance of a Java class. It is called on the `HttpResponseFor<Message>` that a request prefixed with `withRawResponse()` returns, and it yields a `Message`. Here `client` is an `AnthropicClient` and `params` is a `MessageCreateParams`:

```java
HttpResponseFor<Message> message = client.messages().withRawResponse().create(params);

Message parsedMessage = message.parse();
```